To give a Claude Managed Agents agent a standing role, such as acting as a senior code reviewer, write the instruction as a string when you create the agent. In TypeScript, that string goes in the `system` property of the object passed to the beta method `client.beta.agents.create`. The example names the agent "Code Reviewer" and runs it on `claude-opus-5-6` with the built-in toolset.

```typescript
const agent = await client.beta.agents.create({
  name: "Code Reviewer",
  model: "claude-opus-5-6",
  system: "You are a senior code reviewer.",
  tools: [
    {
      type: "agent_toolset_20260401",
      default_config: { enabled: true, permission_policy: { type: "auto" } },
      configs: [
        { name: "web_fetch", enabled: false },
        { name: "web_search", enabled: false },
      ],
    },
  ],
});
```